**Searching across connected sources: where changes are logged**

Members of a Claude organization can search across the organization's connected sources through a setting called "Ask your org". A change to that setting is visible in Anthropic's Compliance API when you list activities with `GET /v1/compliance/activities`. The record holds the earlier and later state as optional, nullable booleans in `previous_value` and `current_value`. Look inside the `updates` of a `ClaudeOrganizationSettingsUpdated` activity for the entry whose `type` is `ask_your_org_enabled`.